Read-side entries (`allowRead` and `denyRead`) in Anthropic Sandbox Runtime (srt) on Linux are matched by the name they are, not by what they point at. An `allowRead` entry re-allows the name it names, so a link planted at an allowed path cannot re-open a denied one. A `denyRead` entry naming a file is lifted only by an `allowRead` entry naming that same file; an `allowRead` entry that is a symlink to the file names the link and leaves the deny in force.